# Questions and answers: the two token limits in on-demand compaction

On-demand compaction (Claude API, beta `compact-2026-09-04`) summarizes a conversation into a signed `compaction` block when the application asks. Two numbers govern it: the conversation size at which you compact, and the `max_tokens` you allow for the summary.

**How late can I compact?**
The conversation you submit has to fit the model's context window, so the request must go out before the history outgrows it.

**How do I measure the conversation?**
After every turn, sum `response.usage.input_tokens` and `response.usage.output_tokens` (Python SDK names). Output counts because the reply travels in the following request. With prompt caching, add `cache_read_input_tokens` and `cache_creation_input_tokens` too. Compare the total with a limit near your real input budget, and compact when it is exceeded and another turn is due, using the conversation's model and system prompt.

**What does `max_tokens` cover on the compaction call?**
It covers everything, including thinking that happens ahead of the summary. Reaching it means no summary is returned.

**What value suits Claude Opus 5.6?**
Its summaries run long, so 16,000 is the minimum to set. At `xhigh` or `max` effort, use at least 64,000 and stream the response.

**What if no summary comes back?**
Keep the history unchanged and try again after the next turn. Checking the stop reason first makes that the default:

```python
summary = client.beta.messages.create(
    model="claude-opus-5-6",
    max_tokens=16000,
    system=SYSTEM,
    betas=["compact-2026-09-04"],
    messages=history,
    compaction={"type": "summarize"},
)
if summary.stop_reason == "compaction":
    history = [{"role": "assistant", "content": summary.content}]
```

Here `client` is `anthropic.Anthropic()`, `SYSTEM` is the conversation's system prompt, and `history` is its message list. The last line overwrites `history` and does not append to it.